Every time an event reaches a subscribed MCP client, the client should save the stream position that came with it. That position is the `cursor` field, delivered together with `eventId`, `name`, `timestamp` and `data`. In the MCP Events extension (Beta), this five-field object, `{eventId, name, timestamp, data, cursor}`, is called an occurrence, and each event arrives as one.